`user.define_outcome` in Claude Managed Agents (beta) is a four-field event that gives a session a rubric-graded goal.

| Field | Contents |
|---|---|
| `type` | The string `"user.define_outcome"` |
| `description` | A string holding the task the agent works toward |
| `rubric` | Required; the grading criteria, in Markdown |
| `max_iterations` | Optional integer; default 3, maximum 20 |

The `rubric` value is either inline text or a reference to an uploaded file.